Hidden resends of a Claude Plugins API upload can be prevented in SDK code but not in the `ant` CLI, which has no switch for disabling retries. In an SDK, the uploading client is configured for zero retries, so that each call produces a single request. A Go program does this through `option.WithMaxRetries()`, Java through `.maxRetries()`, C# through `MaxRetries`, and TypeScript or PHP through `maxRetries`. Each is that language's form of `max_retries`, and the value to set is `0`.